**Cashfree connector: intended uses and API scope**

Cashfree's listing on the Claude marketplace describes the connector as "Built for both operational visibility and developer workflows." The same listing presents its scope as still growing: the connector is evolving beyond dashboard actions to support the full suite of Cashfree, Payouts, SecureID, PPI and Partners APIs, which the listing describes as the APIs used in real-world integrations.